# Design note: the confirmation points in a Claude Desktop on 3P import

An import in Claude Desktop on third-party (3P) loads an export zip file onto a device, adding to the data there and replacing nothing. That makes it the right method for someone who already works on the new device, since an administrator's copy of the data folders would replace their data. Along the way, the user makes several decisions.

## Whose file is it?

The import starts at **Settings > Import & export > Import… > Choose file…** and runs when the user clicks **Import** at the **Review** step. Claude Desktop then asks whether the file is the user's own export.

- **Import as my own** is only for a file that the user made personally.
- **Import sessions only** is narrower. It brings in the sessions, plus only the projects and attached files that those sessions use.

## Should these commands run?

If the file contains local MCP servers, a second dialog displays up to five of them with their commands. **Add** makes the app try to start all of them at once, so the user must recognize every command before clicking it. When a message says that a server couldn't start, the user closes it and finishes the import. **Don't add** doesn't cancel the rest of the import. Servers shown under **Local MCP servers not imported yet** arrive by importing the same file again.

## What should become active?

The remaining setup is left to the user after the import:

1. Accept each project's instructions on the project's page.
2. Copy folders, then attach them there with **Add** next to **Folder**.
3. Turn on the wanted plugins, skills and scheduled tasks.
4. Set up the local MCP servers.
5. Reconnect connectors.